# `before_id` or `after_id`? A comparison for the Compliance API Activity Feed

Two cursor parameters move through `GET https://api.anthropic.com/v1/compliance/activities`, the Activity Feed endpoint of the Claude Compliance API, and they travel in opposite directions. A cursor is an opaque string taken from one response and sent back unchanged, without parsing.

| Goal | Value to persist | Parameter to send it in |
| --- | --- | --- |
| Fetch activities newer than the saved position | `first_id` | `before_id` |
| Walk the other way for a backfill | `last_id` | `after_id` |

For routine incremental ingestion, keep requesting pages until `has_more` comes back `false`. The `first_id` of that final response becomes the next run's `before_id`. In cURL, with a `first_id` from a previous response filled in, the call is:

```bash
curl --fail-with-body -sS -G \
  "https://api.anthropic.com/v1/compliance/activities" \
  -H "x-api-key: $ANTHROPIC_COMPLIANCE_ACCESS_KEY" \
  -H "anthropic-version: 2026-10-21" \
  --data-urlencode "limit=5000" \
  --data-urlencode "before_id=activity_01DeFgHjKmNpQrStUvWxYzAb"
```

A backfill swaps the last parameter for `after_id` and supplies a saved `last_id`.

How far back a backfill reaches depends on retention. Anthropic controls Activity Feed records and keeps them for 6 years. Recording begins when the Compliance API is first enabled for the organization, and earlier activity is not filled in; Access Transparency events, for enrolled organizations, are the exception.

The 6-year limit means a backfill cannot serve a longer horizon. When a legal-hold or audit horizon for activity metadata or local session transcripts (sessions on users' machines) runs past 6 years, copy Activity Feed pages and those transcripts into your own archive at the time you ingest them.